# Worked Example: Reading a Claude Connector's Dashboard

Consider a hypothetical developer who owns a connector published in Claude's directory and has heard from a user that it sometimes fails. The connector observability dashboard, which Anthropic announced on June 8, 2026, offers three kinds of information, and this example applies each in turn.

**Is the connector healthy?** The developer starts with errors and latency. The dashboard shows the connector's health score, its error rates and its latency at a glance. Suppose the error rate confirms the complaint. The next question is which part of the connector is responsible, and the dashboard's per-tool error breakdowns are meant for that: they separate errors by tool so the owner can pinpoint what is failing. In this example, most of the errors belong to a single tool, which becomes the place to begin debugging.

**How much is it being used?** The developer then turns to adoption. Three measures are available over time: active users, total tool calls and directory rank. Because each is tracked over time, the developer can see whether use of the connector has been rising or falling during the period in question.

**Where are people using it?** Finally, the developer looks at usage by product. The dashboard compares tool calls across Claude, Claude Code, Cowork and more, which shows where users are engaging. If most calls in this example come from Claude Code, the developer knows which product accounts for the largest part of the connector's use.